An e-bike repair network's alert for rapid security edits has opposite faults in two versions. One repeats the same warning on every run; the other misses a spree whose final record showed up the next morning.

The sample Security posture burst rule on Claude Platform avoids both by using two clocks on Compliance API Activity Feed activities:

```sql
type == "org_security_control_attestation_updated"
AND actor.type == "user_actor"
| group by organization_uuid, actor.user_id over a sliding 1 hour of created_at
| where count(distinct id) >= 10
```

Counting runs over every stored activity, by `created_at`, which measures the person's pace and not the pace of ingestion. Alerting is limited to a group that holds an activity stored since the rule's last run. A late activity thus joins a burst whose other activities were stored earlier. The 10 and the 1 hour are example values.